Someone researching the facts of a legal or compliance matter may want to find key documents and analyze them by asking in everyday language. The Claude marketplace lists a plugin that claims this ability, in these words: "Discover and analyze key information and documents using natural language queries." The plugin making that claim is Epiq AI, which surfaces Epiq AI project and matter information in Claude.